A Rust program can fetch one thread of a Managed Agents session, list the session's threads, or archive a thread, but the Anthropic Rust SDK offers no create, update or delete call for threads. Fetching is `retrieve(ThreadRetrieveParams)`, a GET on `/v1/sessions/{session_id}/threads/{thread_id}`. Archiving is `archive(ThreadArchiveParams)`, a POST to that same path followed by `/archive`. Both give back a `BetaManagedAgentsSessionThread`. Listing is `list(ThreadListParams)`, a GET on `/v1/sessions/{session_id}/threads` that gives back `Page<BetaManagedAgentsSessionThread>`. These three make up the beta accessor `client.beta().sessions().threads()`.

```rust
// params: ThreadArchiveParams
client.beta().sessions().threads().archive(params).await // BetaManagedAgentsSessionThread
```